The text field of a resource is where `ant apply` (`ant` CLI 1.30.0 or later) puts the prose of a Markdown resource file, while the frontmatter supplies the request body. Which field that is depends on the kind of Claude API resource:

- Agent: `system`.
- Environment or memory store: `description`.
- Deployment: the first message, which starts each session.
- Vault: none.

Since a vault has no text field, `ant apply` refuses a vault Markdown file that has prose in it. Vault files also need CLI version 1.34.0 or later.